**Telling Claude how a remote MCP server authenticates**

Remote Model Context Protocol (MCP) servers differ in how they let Claude in: some use OAuth, some take an API key, and some need no sign-in at all. When a Pro or Max user adds such a server as a custom connector, Claude picks an option by detection, and the user confirms it or switches to what the server requires. That choice among "OAuth," "API key," and "No sign-in" appears under Sign-in method.